A Claude project is a workspace that has its own context and files, and these persist for everyone working in it. In Claude Enterprise, the projects sharing setting governs how projects spread. It decides whether a project built by one member can be shared with others in the organization, and it also decides how widely that sharing can go.